**Stale test logs and file reads are filling the history**

An agent has gathered dozens of tool outputs that no longer matter, such as earlier test runs and file contents. Slicing those turns out in application code, or folding them into a summary you write, has a cost on Claude models with preserved thinking: the reasoning in the remaining turns becomes invalid. When the target is specifically old tool results, the Claude API feature for clearing them is context editing.